`uprof_` and `ocon_` are the prefixes of the two IDs that you store when you link a customer in Claude Platform OAuth linked billing (beta). An ID such as `uprof_01HV9Z` names the user profile that you created in your own organization for the customer. A `connection_id` such as `ocon_01HV9Z` names the connection, the record tying the customer's Claude organization to that profile. Have both on hand before you manage the customer.